Marisol administers Claude Enterprise for a regional furniture retailer. Her help desk keeps getting the same question from store planners: should they open a chat or start in Cowork for this job? Several have copied half-finished work from one into the other.

The unified Claude experience removes that decision. It merges Chat and Cowork into one Claude experience on web, desktop, and mobile, so members no longer choose between chat and Cowork before they start. In the admin settings it is named "Chat and Cowork unified". It is generally available for Claude Enterprise organizations, and Marisol can turn it on today for the whole organization or start with selected roles. It is not yet available for organizations using zero data retention for Claude Code, the HIPAA-ready configuration, or customer-managed encryption keys.